**Shutdown order for the Claude Enterprise MCP tunnel on Docker Compose: proxy first or client first?**

Client first. The `tunnel-client` service in the reference Compose file declares a dependency on `mcp-proxy`, the tunnel stack's proxy:

```yaml
  tunnel-client:
    depends_on:
      mcp-proxy: {condition: service_started, restart: true}
```

Two behaviors follow from that entry. Compose stops the tunnel client before it stops the proxy, and Compose restarts the tunnel client together with the proxy. The condition is `service_started`, and `restart` is set to `true`. Note which service carries the entry: `depends_on` sits under `tunnel-client` and names `mcp-proxy`, not the other way around.